Turning on Enterprise Frontier Safeguards (EFS) for one end customer is the last onboarding step for a platform offering Claude through Amazon Bedrock. It comes after the customer's project has been created, linked to their user profile, and given its bucket and key. The platform opts that single project into the `anthropic-efs` program, and the AWS CLI command for doing so is `put-trusted-access-program-project-enrollment`:

```bash
aws bedrock put-trusted-access-program-project-enrollment \
  --program-identifier anthropic-efs \
  --project-identifier "$PROJECT_ID" \
  --opt-in enabled \
  --region us-east-1
```